**Q: Our Claude Tag Google Cloud connection is only there for BigQuery, but it's interfering with signed URL and Go module downloads. Do we really have to run a module mirror?**

No. When Claude doesn't need the connection for Cloud Storage, there is a simpler route. Those limits in Claude Tag's federated agent access apply on the hosts in the connection's **Allowed hosts**, so take Cloud Storage out of that list. List only the other Google hosts that Claude needs, such as `bigquery.googleapis.com`, and replace any `*.googleapis.com` wildcard, since it covers Cloud Storage. Then allow `storage.googleapis.com` without a credential. Claude can then download Go modules and signed URLs from that host.